A front-end engineer building a remote music-lesson app notices that students drop out of calls or fail to get in, and she wants her interface to react correctly each time: wait, retry or fix the request.

The Zoom plugin for Claude, in Anthropic's knowledge-work-plugins repository, lists connection errors in the 4000-4999 range of its Zoom Meeting SDK for Web reference, each with its own response.

With `4000` RE_CONNECTING, the SDK is reconnecting to the meeting, so the app waits for reconnection. With `4001` DISCONNECT, the user has been disconnected and should check the network and try rejoining. Code `4003` INVALID_PARAMETER means a join parameter is invalid, so she checks all required fields. Code `4008` PARTICIPANT_EXIST means the user is already a participant, either already in the meeting or needing to leave first. Code `4009` SERVER_ERROR is an internal server error, handled by retrying the request.